Two hundred test cases are written to `feature_list.json` during the first session of the Autonomous Coding Agent Demo in Anthropic's claude-quickstarts repository. That same session reads the application specification in `app_spec.txt`, lays out the project structure, and initializes git. The agent responsible for this session-1 work, one half of the demo's two-agent pattern, is called the Initializer Agent.